Sometimes a platform offering Enterprise Frontier Safeguards (EFS) has only a message ID and needs to know which customer it belongs to. That happens while going through the messages in a Safety Case, and again when an Access Transparency record arrives without `user_profile_id` and offers only `resource_details.id`, which holds the message ID. In both situations the answer comes from one place, the platform's own log of message IDs.